**Question:** I'm following the Claude Cookbook's Python recipe for finding tools with embeddings. My tool definitions are already embedded. What do I do with the search phrase that Claude sends?

**Answer:** Embed it with the same model that embedded your tools. In "Tool search with embeddings" (published November 24, 2025), `embedding_model` is SentenceTransformer's `all-MiniLM-L6-v2`, which runs locally and turns text into a 384-dimension vector, called an embedding. The `search_tools` function starts by encoding the natural-language query:

```python
def search_tools(query: str, top_k: int = 5) -> list[dict[str, Any]]:
    query_embedding = embedding_model.encode(query, convert_to_numpy=True)
```

The tool texts were encoded earlier by that same object:

```python
tool_embeddings = embedding_model.encode(tool_texts, convert_to_numpy=True)
```

Because one model handles both, the query and the tools share one vector space, where texts with similar meanings sit close together and can be compared.